**We moved our internal MCP server to a new subdomain and updated the agent's `url`, but nobody touched the vault. Does the agent just skip that server now?**

It still tries to connect, with no token attached. Claude Managed Agents finds an MCP credential by comparing the server's URL with the `mcp_server_url` on each credential in the session's vaults. If nothing matches, the connection is attempted unauthenticated. A changed subdomain breaks the match, as does a different path or a non-default port, so your old credential no longer applies to the new address. Host casing, a trailing slash or an explicit default port would not have caused this. The vault needs a credential keyed to the new URL before the token is injected again.